**Keeping more than one card on a Claude subscription**

Subscribers to a web-purchased Claude Pro, Max, or Ultra plan can store several cards and pick which one counts as the default. Both steps happen in Settings > Billing. Saving an extra card starts with clicking "Add payment method". Promoting a card that is already saved means opening its three-dot More actions menu and selecting "Set as default".